**Decision Guide: Is Your Old Claude Account Ready to Delete?**

This guide is for people switching to a Claude account with a different email address. Deleting the old account is permanent and ends access to its saved chats, so work through these questions first.

**Does the old account have a Pro or Max plan that hasn't been cancelled?**
Cancel it before deleting. The cancellation takes effect at the end of the current billing period, and the paid plan stays usable until that period is over.

**Is your phone number still linked to the old account?**
Unlinking also comes ahead of deletion. The order for a switch is to cancel the subscription, have the number unlinked by the Support team, and only then delete the account.

**Do you want to keep your data?**
If so, export your Claude data now. Exporting before deletion is the recommended approach, because saved chats become inaccessible once the account is gone.

**What does Settings > Account show?**
Two outcomes are possible on that page:

| What you see | What to do |
|---|---|
| "Delete Account" | Click it and follow the prompts. |
| "Contact support" instead of the delete button | Reach out to the Support team and request assistance with deletion. |